**Q: I assumed that piping MCP Inspector load-test output to a file gives the same thing as `--format json`. My parser can't find `result`. What's going on?**

They are two different shapes. With `--format json`, the load-test summary is wrapped in `{ "result": … }`. With no `--format` and stdout going to a pipe or a file, you get the bare summary as pretty-printed JSON, with no wrapper. The bare form exists so that scripts written against earlier releases keep working.

Your parser expects the wrapper, so be explicit and pass the flag:

```bash
mcp-inspector --cli <server> --method tools/call --tool-name search \
  --tool-arg query=mcp --load --load-requests 500 --format json
```

Omitting `--format` in a terminal gives a third shape, a readable table.